Keeping secrets out of code is the goal behind the storage advice for Model Context Protocol (MCP) clients written in Kotlin. Three places are recommended for keys and secrets: the `local.properties` file, environment variables, and secret managers. A developer working locally can use a `.env` file, with `.gitignore` rules that cover it. The Anthropic key in particular should never be written as a literal in the program; it is supplied through the `ANTHROPIC_API_KEY` environment variable.

```bash
echo ".env" >> .gitignore
```